# Decision guide: will deferring this tool do what you expect?

Tool search on the Claude API (Claude 4.5 and later models) lets Claude load tools on demand, and `defer_loading: true` marks the tools to hold back. Before adding the flag, find your goal below.

**You want less tool text in Claude's starting context.** Deferral fits. The API excludes deferred tools from the system-prompt prefix. A tool that Claude discovers later is introduced inline in the conversation: the API appends a `tool_reference` block, a pointer to the tool, and expands it into the full definition before passing it to Claude.

**You want smaller request bodies.** Deferral does not help. The flag affects the context window only. Full definitions of all tools, deferred or not, go in the `tools` array on every request, since the API uses them server-side for searching and for expanding `tool_reference` blocks.

**You use strict mode and worry about grammar recompilation.** Check the model first. On Claude 5.5 and earlier models, the grammar for strict mode builds from the full list of tools, so pairing it with `defer_loading` does not make the API recompile the grammar. That assurance is stated for those models only.

**You want to defer the rarely used half of a toolset.** This is not possible for the computer use toolset (`computer_toolset_20260801`) or the browser use toolset (`browser_toolset_20260801`). Each one defers and expands as a single unit. The `defer_loading` value, set per member tool in the entry's `configs` object, must resolve identically across all enabled members, and one discovery through search loads every enabled member at once. The available choice is between deferring all enabled members and deferring none.